A tool definition message, sent on the Claude API under the `inline-tools-2026-09-15` beta, is a `role: "system"` message that defines a tool by value. It stays in the conversation history even after the tool is replaced by a new definition or withdrawn. If the tool has a dated `type` that needs its own beta header, that header must therefore go on every later request of the conversation, including requests made after the tool is gone.